**The group name that won't resolve**

Working from his ordinary admin laptop, Oren tries to give Claude Desktop's virtual machine permission to start under his Windows Group Policy. The account search finds nothing, and he wonders whether all of his company's PCs need Hyper-V.

They don't. The devices that run Claude Desktop don't need Hyper-V; the computer used for the edit does. The virtual machine runs under an account in the built-in `NT VIRTUAL MACHINE\Virtual Machines` group, and a computer that doesn't have Windows virtualization features enabled can't resolve that name.

Following Microsoft's guidance, Oren opens the Group Policy Management console on a Windows computer that has Hyper-V enabled and edits **Log on as a service**. In **Add User or Group**, he types the name in full instead of searching for it:

```
NT VIRTUAL MACHINE\Virtual Machines
```

He repeats this in every Group Policy Object that defines the right for these devices.